Dozens of players chat at once with characters in a tabletop-game companion written in C#. The client already has a handler that passes refused requests to another model, and the developer now needs somewhere to keep its memory separately for each player's chat.

In Anthropic's C# SDK, `BetaRefusalFallbackHandler` (namespace `Anthropic.Helpers`, set in the client's `Handlers`) keeps per-conversation state in an object made with `BetaFallbackState.Create()`. The application creates one for a conversation and scopes it around that conversation's calls:

```csharp
var fallbackState = BetaFallbackState.Create();
using (fallbackState.Use())
{
    // this conversation's Claude calls
}
```

The handler is the route for platforms other than the Claude API and Claude Models on Google Cloud (Anthropic managed), the two where server-side fallbacks are documented. A `claude-sonnet-5-5` request that sends `between_tools` can't use it.